Changing an assumption should update the model, which is what "fully dynamic" means for a successful financial model. The model should also balance in its balance sheet and its cash flows, be easy to follow and audit, and carry proper free cash flow (FCF) calculations that support valuation analysis. All four are listed among the success criteria for Task 2 of the initiating-coverage skill, which Anthropic includes in the equity-research plugin of anthropics/financial-services.